**How to set team norms for humans and agents, following Anthropic's practice**

In "Building effective human-agent teams," published June 24, 2026, Anthropic said it had spent the last several months testing the technology that human-agent teams require. Its conclusion was that technical capabilities are not enough, and that teams also need shared norms and specific ways of working. The steps below restate the practices it describes for its own teams.

**Working in public**

1. Choose a handful of security boundaries for the company, then create workspaces and document sharing settings that match each one. Anthropic applies its boundaries to whole Slack workspaces, meeting transcripts and doc libraries rather than deciding doc by doc. Inside a boundary, context reaches every teammate, human or AI, which Anthropic says widens access, cuts confusion about sharing and removes decision fatigue.
2. Make new communication channels public within the organization by default.
3. Ensure that decisions land in channels, docs and meeting notes every time.
4. Write artifacts and meeting notes so that agents can find them, because agents are now a primary consumer of team documentation.
5. Give AI the tools and information its job needs.

Anthropic cautions that defaulting information to internally public can require cultural shifts.

**Defining roles**

6. Have the team's humans and agents agree on a task set that says who does what.
7. Keep humans and agents in the same shared threads, so that anyone can pick up where anyone left off.
8. Confirm that both humans and agents have the right tools for their respective jobs.
9. Write descriptions of the agents' roles and scopes.